**Create PR** in an SSH session of the Claude Desktop Code tab works on the remote machine: Claude pushes the branch and runs `gh pr create` there. For that reason, set up `git` and the GitHub CLI (`gh`) on the remote machine before you click the button. Then check there that pushing works and that `gh` reports you are logged in:

```
git push
gh auth status
```